**Why "after" does not mean "later" in the Compliance API**

Newcomers to Anthropic's Compliance API often read `after_id` as "after in time." The parameter means "after in result order." A cursor parameter chooses the page direction, and the endpoint's own sort order decides whether that direction leads into the past or toward the present.

The Activity Feed (`GET /v1/compliance/activities`) shows the effect. It records authentication, chat, file, project, administrative, and platform activity across an organization, and it lists entries in reverse chronological order. When two entries share a `created_at` value, the activity ID settles their order. Because the newest entries come first, the page after the current one holds older entries:

```bash
curl --fail-with-body -sS -G \
  "https://api.anthropic.com/v1/compliance/activities" \
  -H "x-api-key: $ANTHROPIC_COMPLIANCE_ACCESS_KEY" \
  -H "anthropic-version: 2026-10-21" \
  --data-urlencode "limit=2" \
  --data-urlencode "after_id=$LAST_ID"
```

Here `LAST_ID` is the `last_id` returned by an initial call to `/v1/compliance/activities?limit=2`, sent back unaltered. To step back a page, send `first_id` as `before_id`. A single request can carry `after_id` or `before_id`, never both.

Chats and chat messages use the same cursor parameters but sort oldest first, so the time direction seen on the feed does not carry over to them.

The remaining list endpoints use page tokens, where the response's `next_page` is sent as `page`. Local and remote sessions in that group sort newest first, and session messages sort oldest first by default. Organizations, projects, project attachments, users, roles, role permissions, groups, and group members have an endpoint-specific order. Files sit outside both schemes, since each file is fetched by its ID.